A community theater's ticketing app has an agent that drafts playbills. The developer planned to upload the theater's playbill procedure once through an endpoint and to switch on some ready-made capabilities from Anthropic alongside it.

Neither step carries over to Claude Managed Agents on Amazon Bedrock (beta). It has no Skills API and no prebuilt skills. A skill there is a folder, and it can be kept in one of two places:

- In the sandbox, where the session's tools run.
- In Amazon S3, but only when the sandbox is Amazon Bedrock AgentCore Runtime.

If the playbill sessions run on AgentCore Runtime in the theater's AWS account, the folder can sit in S3. If they run on the developer's own machine, it goes in the sandbox. AWS's page Add tools and skills has sample requests with skills.